Late in the evening, a graduate student running Claude Code on Windows starts a repeating task on her analysis scripts with the Ralph Loop plugin. An unfamiliar message appears, and she wants to know whether her prompt or her computer is to blame.

The Ralph Loop README lists two errors of the kind she may be seeing:

```
wsl: Unknown key 'automount.crossDistro'
execvpe(/bin/bash) failed: No such file or directory
```

Both point to the shell. The plugin's Stop hook, the bash script that blocks Claude's exit and feeds the prompt back, needs Git for Windows. When the `bash` command resolves to WSL bash, which is often misconfigured, in place of Git Bash, the hook fails with errors like these. The README's fix is editing the cached plugin's `hooks/hooks.json` so that its command calls `C:/Program Files/Git/bin/bash.exe` explicitly.